**How the benchmark costs in Anthropic's cost and intelligence guide are priced**

Anthropic publishes a guide to optimizing for cost and intelligence on Claude Platform, and its figures follow a few accounting conventions. The measurements come from Anthropic's own internal runs of each benchmark, unless a particular reference states a different origin. Costs are expressed in US dollars, and unless a note says otherwise they reflect the list prices that applied at the time a given benchmark was run.

Two Sonnet models have their rates stated explicitly. For Claude Sonnet 5, the guide charges $2 USD for every million input tokens and $10 USD for every million output tokens. The Claude Sonnet 5.5 results from the runs of September 24, 2026, carry those same two rates.

Cache reads on Claude Sonnet 5.5 are handled separately. A cache read is input served from the prompt cache, and its price differs from model to model. Claude Sonnet 5.5 launched with cache reads at $0.20 USD per million tokens, and the current price is $0.10 USD per million. The September 24 figures take the token counts recorded for each run and apply the current $0.10 rate, so they do not reflect the launch price.

Some charts carry the label "notional USD." On such a chart, every request's token counts have been priced at the stated rates. The dollar amounts are therefore computed values, and they should not be read as totals taken from invoices.